How far should a model upgrade reach in a repository? If a prompt gives a target Claude model and leaves that open, Claude asks first and offers three answers: a list of files, a subdirectory, or the whole working directory. This applies equally to Managed Agents (beta) code and Messages API code. Stating a scope up front, such as `everything under src/` or `apps/api.py and apps/worker.py`, limits the edits to that part of the project. The behavior belongs to `/claude-api migrate` in the `claude-api` Agent Skill, as in `/claude-api migrate everything under src/ to the latest Claude Opus model`.